**Exposing a sales database to Claude's scripts**

To let code written by Claude Opus 5.6 run SQL against a sales database, define a tool with a name, a description of the output format, an input schema, and a field marking code execution as its caller. List it in `tools` beside the code execution tool (`code_execution_20260120` or later). Your client should still handle a direct `tool_use`, since the marking is not a hard block.

```python
# Python SDK
tools = [
    {"type": "code_execution_20260120", "name": "code_execution"},
    {
        "name": "query_database",
        "description": "Execute a SQL query against the sales database. Returns a list of rows as JSON objects.",
        "input_schema": {
            "type": "object",
            "properties": {"sql": {"type": "string", "description": "SQL query to execute"}},
            "required": ["sql"],
        },
        "allowed_callers": ["code_execution_20260120"],
    },
]
```

On the Claude API, that `allowed_callers` field turns on programmatic tool calling for `query_database`.